**Q: I'm new to Claude plugins. How many skills come with Appointment Booking for GoHighLevel, and what are they called?**

There are eight. In this MakeBox plugin from the Claude marketplace, each skill is a named task with a description of what it does and when to use it. For looking at the calendar there are `show-schedule` and `find-free-times`. Changes to the calendar go through `book-appointment`, `move-or-cancel-appointment` and `block-time-off`. Follow-up with customers is the job of `confirm-visits` and `handle-no-shows`. The eighth, `more-gohighlevel-tools`, reads or changes the parts of GoHighLevel other than appointments and shows everything MakeBox can do there.